**Q: I want an exhaustive `switch` over plugin load error types in my TypeScript Agent SDK app. What's in each error, and what's the full list of types?**

There's no closed list to switch over. Each entry in `plugin_errors` on `SDKSystemMessage` (declared in Agent SDK v0.3.283 or later) has `plugin`, the failing plugin's ID or a positional tag such as `inline[0]`; `type`, the error category; `message`, display text describing the failure; and an optional `path`.

The `type` string comes from an open set that includes `path-not-found` and `manifest-validation-error`. Handle the values you know and treat any other as a generic failure:

```typescript
for (const err of message.plugin_errors ?? []) {
  switch (err.type) {
    case "path-not-found":
    case "manifest-validation-error":
      console.error(err.type, err.plugin, err.message);
      break;
    default:
      console.error("Plugin load failure:", err.plugin, err.message);
  }
}
```